**`command` source plugins and `/plugin` installs in Claude Code**

A plugin with a `command` source is one that Claude Code can reload by itself. Installing from the `/plugin` interface is a second case where Claude Code can act on its own: it can activate the new plugin during the install. Activation at that point isn't certain, so the install summary reports whether it happened. Both cases sit alongside the usual route for changes made in the `/plugin` menu, which is `/reload-plugins`.